A children's storytelling app has an agent with one built-in capability the designers never want it to have. The developer looks through the approval settings for a "never" option and finds only three others.

Permission policies in Claude Managed Agents (beta) aren't meant for removal. A policy controls when an enabled tool runs: `auto` lets the server allow, deny, or ask; `always_ask` holds each call for approval; `always_allow` runs calls without a check. Under any of the three, the tool is still part of the agent.

Taking a tool away is a separate step: disable it, which removes it from the agent entirely. For the storytelling app, the unwanted capability gets disabled, while the tools that stay enabled each run under a permission policy.